**Q: Access granted, but nothing seems different in our workspaces. Did EFS fail to activate?**

Nothing failed. On Claude Platform on AWS, getting access to Enterprise Frontier Safeguards (EFS, in beta) is an organization-level step, and it doesn't turn EFS on for any workspace. An Organization Admin has to turn EFS on for each workspace in the Claude Console. One thing did change with access: the Compliance API is now on for your organization, and accepting the EFS terms also turns it on for any other eligible organization linked to your Verification Portal profile. The next steps are to add your cloud resources, turn on EFS for a new workspace, and check the setup.